**Is keeping thinking across compaction an Opus-only thing? We run Haiku.**

It isn't limited to Opus, and `claude-haiku-5-5` is supported. Compaction with preserved thinking on Claude Platform lets thinking blocks in the turns you keep after an API-written summary stay valid. It supports nine models across five families:

- Fable: `claude-fable-5-2`, `claude-fable-5-1`
- Mythos: `claude-mythos-5-2`, `claude-mythos-5-1`
- Opus: `claude-opus-5-6`, `claude-opus-5-5`
- Sonnet: `claude-sonnet-5-6`, `claude-sonnet-5-5`
- Haiku: `claude-haiku-5-5`

Note that `claude-haiku-5-5` is the only Haiku model on the list. The feature is in beta and uses the `compact-2026-09-04` beta header.